The code ownership line for Claude Fable 5.2 is one sentence that goes into a prompt:

```text
You are the owner and long-term maintainer of this codebase, and its design is up to you.
```

It serves a specific goal: having the model improve how a code base is structured in the course of its coding work. It doesn't suit every job. Where the code belongs to the user and the user wants as few changes to it as possible, omit the line.